Three workflow types (parallelization, chaining and routing) are taught near the end of Claude Academy's "Claude on Google Cloud" course on Claude with Vertex AI. The same stretch includes lessons on agents and tools, on environment inspection, and on workflows compared with agents. Learners looking for this material should open the module called "Agents and workflows", which ends with its own quiz.